# Timeline: New Flags and Environment Variables in Claude Code 2.1.128 to 2.1.133

This timeline follows additions to Claude Code's command line and environment across four releases, oldest first.

**2.1.128.** The `--plugin-dir` flag was widened. It already took directories, and it now took `.zip` plugin archives too.

**2.1.129.** Plugin archives could be loaded remotely: the new `--plugin-url <url>` flag fetches a plugin `.zip` from a URL for the current session. The release also brought `CLAUDE_CODE_PACKAGE_MANAGER_AUTO_UPDATE`, which applies to Homebrew and WinGet installations. When the variable is set there, Claude Code runs the upgrade command in the background, then prompts the user to restart.

**2.1.132.** Two variables arrived, and they travel in opposite directions. The user sets `CLAUDE_CODE_DISABLE_ALTERNATE_SCREEN=1` to opt out of the fullscreen alternate-screen renderer, which keeps the conversation in the terminal's native scrollback. Claude Code itself supplies `CLAUDE_CODE_SESSION_ID` to the Bash tool's subprocess environment, with a value matching the `session_id` given to hooks.

**2.1.133.** The active effort level became readable from outside the conversation. A hook can take it from the `effort.level` JSON input field or from the `$CLAUDE_EFFORT` environment variable, and Bash tool commands have access to `$CLAUDE_EFFORT` too:

```bash
echo "$CLAUDE_EFFORT"
```